**Which judgments stay with people**

A general counsel at a private company is cautious about using an AI tool for deal updates. He asks whether it will re-rank issues by importance, pick a response to them or email the result to the board.

The deal-team-summary skill in the corporate-legal plugin of Anthropic's anthropics/claude-for-legal repository states three limits that answer him.

It doesn't make the materiality call, the judgment of whether an issue matters enough to the deal. It reports the calls that were made at extraction time, when the findings were drawn from the documents.

It doesn't decide what the deal team does about a finding. It surfaces the decision, and the brief's template records who decides and by when.

It doesn't distribute the brief. The skill drafts it and a human sends it, so nothing reaches the board from this skill until someone on his team chooses to send it.